An operations director has finished reading a customer's data terms. The customer's portal offers a checkbox that would execute the agreement automatically, and he assumes that ticking it is less serious than putting his name on paper.

The dpa-review skill in the privacy-legal plugin of Anthropic's claude-for-legal repository treats both the same way. It regards reviewing a Data Processing Agreement (DPA) as research. Signing it, or instructing someone to countersign on the company's behalf, is the consequential act.

The skill places a gate, a check that must be passed first, before signing or countersigning. That gate also covers returning an executed version, consenting to automatic execution on a counterparty platform, and instructing a signatory to execute. The director's checkbox is the second of those cases, so it falls under the gate.